**Q: I'm a little nervous about editing my profile. I assume `/law-student:customize` checks with me before it saves anything?**

It is written to. The customize skill in the law-student plugin of Anthropic's claude-for-legal repository gives Claude a set order for making a change: show the current value, ask for the new value, explain what changes downstream, confirm, and then write the change to the config. "Downstream" means the effect on the plugin's other skills, for example how adding a class affects `/outline-builder` and `/flashcards`. Confirmation therefore comes before the write, and by that point you have seen both the old setting and what the new one will alter.